`currentUser()` and `membersOf("group")` open the list of functions in the JQL reference of the jira-api skill, which belongs to the jira plugin in `anthropics/claude-tag-plugins`. JQL is the query syntax for searching Jira issues, and these functions are written inside its queries. Ten of the listed functions concern users, logins or time; `membersOf` is the only one of them shown with an argument, a quoted group name.

```
currentUser()   membersOf("group")   currentLogin()   lastLogin()
now()   startOfDay()   endOfDay()
startOfWeek()   startOfMonth()   startOfYear()
```